**Managing federation rules in Python**

*Anthropic Python SDK, organization federation rules. Which methods add, read, edit and list them?*

Everything hangs off `client.organization.federation.rules`. A new rule comes from `create(**params)`, a POST to /v1/organizations/federation_rules. An existing rule is read with `retrieve(federation_rule_id)`, a GET on /v1/organizations/federation_rules/{federation_rule_id}, and edited with `update(federation_rule_id, **params)`, a POST to that same path. These three methods share the return type `FederationRule`. The `list(**params)` method performs GET /v1/organizations/federation_rules and returns `SyncPageCursor[FederationRule]`.

```python
rules = client.organization.federation.rules
rule = rules.create(**params)
rule = rules.retrieve(federation_rule_id)
rule = rules.update(federation_rule_id, **params)
page = rules.list(**params)
```